Debates over the quality of an LLM eval are surprisingly often about code that does not run at present. Two ways to find that out early are a single end-to-end run on the cheapest model available and a search for the results of earlier trials. Either is suggested as something to do before deeper auditing in Phase 1 of the eval-audit-and-sweep skill, from Anthropic's "Picking the Right Model" workshop at Code with Claude.